Claude Mythos 5.2 is open only to organizations that Anthropic has verified through one of its verification programs, of which the Cyber Verification Program is an example. There are two ways to ask for access. An organization can apply to whichever program covers its use case, or it can get in touch with its Anthropic account team. This requirement sets the model apart from Claude Fable 5.2, which has the same capabilities and can be used on the Claude API without access approval.